The output token figures in Anthropic's August 2026 answer-format test cover thinking as well as the final reply. The Claude Sonnet 5 requests in that 20-issue triage job included no thinking setting, so the model's default applied. About half of the responses contained thinking, and those tokens went into the output counts used to compare the one-line, two-line, and memo formats.